**Memo to budget owners: who controls speed after the Claude Opus 5.6 upgrade**

Fast mode is a speed option that Messages API requests select with `speed: "fast"`. Before engineering upgrades to Claude Opus 5.6, budget owners should know where that setting lives and what it can cost.

**The billing risk.** Services built on Claude Opus 4.6 may still contain `speed: "fast"` without anyone noticing, because Claude Opus 4.6 can accept it and run at standard speed. Claude Opus 5.6 treats it differently. On a platform where that model has fast mode, the requests are billed at premium prices.

**The failure risk.** Where fast mode isn't available for a Claude Opus 5.6 request, the setting produces an error. Code coming from Claude Opus 5.5, Claude Opus 5 or Claude Opus 4.6 is exposed to this. Claude Opus 5.6 offers fast mode on Claude Models on Google Cloud, in the Anthropic managed and the Google managed versions, and engineers should confirm availability ahead of the switch.

**What to ask engineers to remove for standard speed.**

- In Messages API code: the `speed` field (`Speed` in C# and Go), along with the `fast-mode-2026-02-01` beta header if the code sends it.
- In Claude Managed Agents: `speed` inside the agent's `model` object (`Speed` and `Model` in C# and Go).

**The Microsoft Foundry exception.** For services migrating from Claude Opus 5.5 on Microsoft Foundry, the deployment sets the speed. A `claude-opus-5-6` deployment runs at standard speed, and fast mode means keeping the `claude-opus-5-5-fast` deployment.